`role 'system' is not supported on this model` is the error message that the Claude API returns, with HTTP status 400, when a request includes a mid-conversation system message and the chosen model lacks support for it. Such a message is a `{"role": "system", ...}` entry appended to `messages` to deliver an operator instruction partway through a conversation. The feature is model-gated, so the `model` named in the request must be one that supports it.